**`BetaManagedAgentsFileResourceParams`: `FileID` and `MountPath`**

`anthropic.BetaManagedAgentsFileResourceParams` describes an uploaded file to mount in a Claude Managed Agents session, using the beta Go SDK. `FileID` holds the ID from `client.Beta.Files.Upload`, and `MountPath` gives the mount path, wrapped in `anthropic.String`. At session creation, a pointer to it goes in the `OfFile` variant of `BetaSessionNewParamsResourceUnion`, inside the `Resources` slice passed to `client.Beta.Sessions.New`.

```go
Resources: []anthropic.BetaSessionNewParamsResourceUnion{{
    OfFile: &anthropic.BetaManagedAgentsFileResourceParams{
        FileID:    file.ID,
        MountPath: anthropic.String("/data.csv"),
    },
}},
```